Just-in-time (JIT) provisioning automates account creation for Claude organizations that have single sign-on (SSO) configured. Members assigned to the Anthropic app in the Identity Provider get an account automatically the first time they log in. On plans with multiple seat types, they receive the highest-available seat type at that first login, and on single-seat Enterprise plans they receive the Enterprise seat. Admins and above can manually reassign seat types afterward in Organization settings > Members.